`items.group`, in the Anthropic Terraform provider's `anthropic_workspace_rate_limits` data source, describes the rate-limit group that an entry's limits apply to. It has one nested attribute for each group type. `batch` stands for the Message Batches API, `files` for the Files API, `model_group` for a family of models, `skills` for the Skills API, `token_count` for the Token Count API, and `web_search` for the Messages API web search tool.